Warehouse syntax comes first and ready-made queries come last in the sample ShopCo analyst skill from Anthropic's `data` plugin. SQL Dialect opens the file. Entity Disambiguation and Business Terminology follow, settling what words mean. Standard Filters and then Key Metrics come next, after which Knowledge Base Navigation points to the reference files and Common Query Patterns finishes the document. That sequence of seven headings is the structure of the example `SKILL.md` produced by the `data-context-extractor` skill for ShopCo, a fictional company.